Dmitri's prototype add-on for the Model Context Protocol (MCP) has settled down, and he wants other teams to feel comfortable using it for real work. So far he has only a written specification.

The next stage for an Experimental MCP extension is Beta, and the route has four steps. First, Dmitri creates a SEP, a proposal in the main MCP repository that follows the standard SEP guidelines, with type Extensions Track. It states whether the extension is intended to become Stable or to be promoted to Core. Second, he builds at least one reference implementation in an official SDK; the SEP cannot be reviewed without it. Third, the Core Maintainers review the SEP and have final authority over inclusion. Finally, once the SEP is accepted, he opens a PR that moves the extension to `specification/beta/` in an `ext-` repository, and a Core Maintainer approves the move.